Before pinning a session to a specific version of a Claude Managed Agents (beta) agent, a developer may want to see which versions exist and when each was updated. A short loop in the Anthropic Go SDK prints that list from `version.Version` and `version.UpdatedAt`, drawing its items from the iterator that `client.Beta.Agents.Versions.ListAutoPaging` returns for the agent ID.

```go
iter := client.Beta.Agents.Versions.ListAutoPaging(ctx, agent.ID, anthropic.BetaAgentVersionListParams{})
for iter.Next() { version := iter.Current(); fmt.Printf("Version %d: %s\n", version.Version, version.UpdatedAt.Format(time.RFC3339)) }
if err := iter.Err(); err != nil { panic(err) }
```